"Pending" describes a call to the Claude API's beta advisor tool that the executor model has requested and the advisor model has not yet answered. In the response, the advisor's `server_tool_use` block is present and no `advisor_tool_result` matches it. Two stop reasons can leave this state: `stop_reason: "pause_turn"`, and `stop_reason: "tool_use"` when the executor also called a client tool (one of your application's own tools) in the same turn.